**desk_agent's policy manual**

The policy manual in `desk_agent`, the auto-claims eval behind the Claude Cookbooks latency cookbook, is the cost optimization cookbook's manual with three parts added. Section 9 is a settlement procedure, Appendix A is a parts catalogue, and Section 10 sets out the assistant's three tasks. The assistant reaches the letter templates and the catalogue rows through two tools, `get_template` and `lookup_parts`, and that arrangement keeps them out of the prompt.